DXC Technology employs 14,000 people in its insurance business, and at the time of Anthropic's case study thousands of them were using the company's Claude-powered capabilities. The case study also says who builds those capabilities and with what tool: DXC's field development engineers, working with Claude Code.